The Claude Enterprise seat migration, from Standard and Premium seats to usage-based Claude Enterprise seats, does not create a new org. The organization ID and UUID stay the same. Also unchanged are all user accounts and sessions, SSO and domain verification, Compliance API access and keys, admin roles and permissions, and the feature and capability toggles.